Faces in Priya's Linux video preview have the right outlines but misplaced colors. Her loop uses the same position to look up brightness and color for every pixel of a Zoom Video SDK frame.

In YUV420, the Y plane (brightness) is full resolution, while U and V (color) are each 1/4 resolution, so they need their own index. The example in the Zoom plugin's Linux Video SDK guide computes `y * width + x` for Y and one shared index for U and V, and it places the RGB output at the Y index times 3:

```cpp
int yIndex = y * width + x;
int uvIndex = (y / 2) * (width / 2) + (x / 2);

int Y = (unsigned char)yBuffer[yIndex];
int U = (unsigned char)uBuffer[uvIndex];
int V = (unsigned char)vBuffer[uvIndex];

int rgbIndex = yIndex * 3;
```

The buffers are `char*`, and the example casts each value to `unsigned char` when reading it.